Ten turns into every session, a home-brewing coach swaps to a cheaper Claude model on the theory that the hard recipe planning is finished. The request right after the swap is unexpectedly expensive, and some later answers ignore earlier reasoning about the batch.

Both symptoms match a mid-conversation model switch on the Claude API. The switch cold-starts the prompt cache, so the stored conversation prefix is not reused. Where the new model cannot read the old model's thinking blocks (its recorded reasoning), the conversation runs on without that reasoning.

Model switches belong between conversations. The developer picks the model when a session opens and keeps it until the session ends. To spend less on routine turns, the app can vary effort between user turns with the per-message form, which keeps the cached prefix where that form is accepted. It is a tradeoff and needs validation on the eval.